**Enable computer use toggle: missing or grayed out**

The **Enable computer use** toggle in Claude Desktop, found in **Settings > Capabilities**, can be missing or grayed out. First confirm the plan and platform requirements: macOS 14 or later or Windows, with a Pro, Max, or Ultra plan, or a Team or Enterprise plan (public beta) on v18.33141.0 or later with computer use turned on by an Owner. Some organizations can't turn it on. Then update and restart the app. Anyone with a custom role on Enterprise should ask an Owner to give that role access to computer use.